Shipments are never in the `data-consolidate` workbook, so they come from the ERP, either Oracle NetSuite or Infor M3. The workbook does hold work orders, lots and on-hand inventory, with one row per part per location on the `inventory` tab, while drawings, specs and the quality document library live in Microsoft 365. A plant with no connector can still get a nonconformance report from pasted findings, inspection exports and uploaded drawings. These are the inputs of `ncr-writeup` in Anthropic's Claude for Manufacturing plugin.